# Decision Guide: Intuit Accountant Suite or Intuit QuickBooks Connector?

The listing for the Intuit Accountant Suite connector in the Claude marketplace explains how it relates to a second connector, the Intuit QuickBooks connector. The choice between them turns on who is doing the work.

**Are you running a small business?** Use the Intuit QuickBooks connector. The Intuit Accountant Suite listing directs small businesses there instead.

**Are you an accounting or bookkeeping firm working on clients' books?** Intuit Accountant Suite is the connector built for you. It lets a firm categorize, reconcile, close and report on QuickBooks client books from inside Claude.

**Do you handle several clients in one sitting?** Intuit Accountant Suite supports switching between clients without leaving the current Claude conversation, and it keeps the same role-based access and control as you switch.

**Are you looking for features designed specifically for accountants?** The stated difference from the Intuit QuickBooks connector is that Intuit Accountant Suite is built for accountants. Its listing says the connector will include new features made explicitly for accountants and that these will be rolled out across the beta. That statement is about the future, so it describes plans for the beta period and does not name the features or give dates.

**Do you lack an Intuit Accountant Suite account?** According to the listing, you can create one for free.